The Claude API feature called turn-scoped system messages is in beta and is switched on with the beta header `mid-conversation-system-clear-at-2026-08-21`. Such a message sits inside the `messages` array with the `system` role and a `clear_at` value of `"next_user_message"`:

```json
{"role": "system", "content": "...", "clear_at": "next_user_message"}
```

The API clears the entry once a later user message exists in the conversation, and from then on the model no longer reads it. One use is the per-turn reminder that asks Claude Fable 5.1 to request independent tool calls together.